No special commands are needed to explore Global Burden of Disease data in Claude. Someone can begin with a plainly worded question, such as "What are the top causes of death in Nigeria?", and use follow-up questions to narrow the results, broaden them or challenge them. This conversational way of working is how the Claude marketplace listing describes using IHME GBD, the connector for the Institute for Health Metrics and Evaluation's study.